`$span->activate()` makes an application's OpenTelemetry span the active one and returns a scope, stored as `$scope`, in the PHP pattern for wrapping an Anthropic PHP SDK call. The span comes from a tracer obtained with `Globals::tracerProvider()->getTracer('my-service')` and is started with `spanBuilder('summarize_issues')->startSpan()`. The Claude API call runs in a `try` block, and the `finally` block calls `$scope->detach()` followed by `$span->end()`.

```php
use OpenTelemetry\API\Globals;

$tracer = Globals::tracerProvider()->getTracer('my-service');
$span = $tracer->spanBuilder('summarize_issues')->startSpan();
$scope = $span->activate();

try {
    // Anthropic PHP SDK call goes here.
} finally {
    $scope->detach();
    $span->end();
}
```